# Troubleshooting: 400 approval errors in a workspace with Enterprise Frontier Safeguards on

**Applies to:** platforms on Claude Platform that offer Enterprise Frontier Safeguards (EFS) to their customers.

**Symptom.** Anthropic refuses a request in a workspace with EFS on and returns a 400 error. The field `error.details.error_code` holds one of three values:

- `storage_not_approved`
- `human_review_exemption_not_approved`
- `access_transparency_not_approved`

Note which workspace produced the error. The last code, `access_transparency_not_approved`, can also come from the workspace without EFS, and those requests are handled under the guidance for customers without EFS.

**Causes to check in the EFS workspace**

| Question | Action |
| --- | --- |
| Does the request carry an approved user profile ID? | Confirm that the ID is present and that the profile is approved. |
| Is this your platform's own request? | Stop sending your own requests through that workspace. |
| Is `storage` or `human_review_exemption` still `inactive` after a few minutes? | Apply the inactive-feature fix, which starts by checking whether you marked the customer as eligible while you had only the zero data retention (ZDR) terms. |
| Do refusals persist a few minutes after both features are `active`? | Ask your Anthropic account team. |

**What the error cannot tell you.** These refusals are not a way to discover which user profiles lack approval. Some requests from an unapproved profile might go through without being refused, so the absence of a 400 error does not show that a profile is approved. EFS still applies to the requests that pass, and their safety data is held in the workspace's bucket.